**What's the practical difference between "Try again shortly" and "Try again later" in Compliance API local session 503s?**

The two "shortly" bodies are ones you retry with exponential backoff. The "later" body is this one:

```text
The local-sessions index cannot currently evaluate retention overrides for this page. Try again later.
```

On the retrieve and messages endpoints it says `for this session` in place of `for this page`. It means that a retention or data-handling setting covering one or more of the requested sessions could not be evaluated yet. The cause lies in the data and settings of the organization that ran the session, not in server load, and the condition can last for an extended period. Don't keep a paginated walk open waiting for it to clear; return to the affected data on a later run.